Circuit-debugging questions proved hard for an electronics hobbyist assistant on the Claude API. The strongest model tier in the team's test grid failed at low effort, and its passing settings cost nearly as much as the frontier tier that the team had screened out as too expensive.

Those two conditions fire the extension trigger of the model × effort cost walk. The frontier tier's low-effort cell sits above the grid as an on-fail extension, and it is probed before stopping when the top row's low cell fails and that row's passing cells price near the extension tier. Its cost is projected from a measured low-effort token profile, since a profile at another effort overstates it. This is the walk's single upward move, and the only way to recover a tier that the cost-plausibility screen wrongly excluded.